A security reviewer at a marketplace finds a product review that contains hidden characters and text dressed up as a new conversation turn. She asks what happens to such text before a shopping agent's model reads it.

In the reference agents of anthropics/commerce-agents, every tool result from catalog, review, policy, order, metric, message or web content goes through `Fence.fence_payload` in `commerce_common/fencing.py`. A fence is a labeled wrapper around third-party text. The function NFKC-normalizes the text, removes invisible and control characters, and replaces fence markers, forged turn markers and special tokens. It then wraps the content in the role's label and cuts it at `max_fenced_chars`. The review she found would lose its hidden characters and have its forged turn marker replaced. No handler has to remember this step, because the executor's `_fenced` applies it to every handler.